**Timeline: dates attached to Claude Code 2.1.353**

Anthropic's changelog for Claude Code, its agentic coding tool for the terminal and IDE, ties four dates to version 2.1.353. They concern one model, one kind of network connection and one installation rule.

**September 14, 2026.** Claude Opus 4.1 was retired on Vertex. Version 2.1.353 added retirement warnings for this model, and the `/model` command is the way to move to another one.

**On or after January 4, 2027.** Claude Code on the web stops connecting from cloud sessions to servers that support only DSA or the original Diffie-Hellman. Version 2.1.353 deprecated these connections, and the changelog tells owners to update such servers by then. The same release gave Claude Code on the web a new prefix for cloud environment setup scripts. A command written after `with-network-secrets` can use the environment's network secrets, for example to reach a company's own registry.

**From January 6, 2027.** Native installs change how they respond when a release channel moves backward. If the channel goes back to a release earlier than 2.1.353, a native install stays on the version it already has. Anyone who wants the older release can still install it by naming it:

```bash
claude install <version>
```

**January 8, 2027.** Claude Opus 4.1 retires on Amazon Bedrock. The retirement warnings in 2.1.353 cover this date as well, and `/model` again switches the model.

The three January dates fall within five days. January 6 and January 8 are fixed days, while the cutoff for DSA and original Diffie-Hellman connections is stated as "on or after" January 4.